After `example.com` is blocked in a Claude Tag Bundle, Claude might still open a page there with its fetch tool or reach it over plain HTTP. In an Anthropic-hosted environment, those requests, along with some package installs, are neither allowed nor blocked by a Bundle's domain entries, which see only traffic that passes through Agent Proxy. Closing the gap takes a second step, which is using an environment that doesn't allow the host. The control that decides these requests is the environment's network access setting, not the beta, Claude Enterprise-only Claude Tag domain entries.